Hamid drives a delivery van and reads English well enough, but he thinks faster in his first language. On breaks he types questions to Claude about starting his own courier business, and he finds the typing slow. He assumes that speaking to an assistant would only work in English.

Voice mode, the Claude feature for complete spoken conversations, supports talking with Claude in many languages. Hamid speaks his question and listens to Claude's voice response, so it is worth trying in the language he is most comfortable with.

To begin on his phone, he opens the Claude app, taps the sound wave symbol next to the microphone icon in the text input field, chooses a voice and starts speaking. Voice mode is a beta feature available on all plans, on iOS, Android, Claude Desktop, and the web.